Tomás, a backend developer at a travel agency, copied the headers from another of his scripts to register his company's cloud bucket with Anthropic. Before running it, he wants to know which Anthropic headers the call really needs.

Create External Storage in the Claude API (`POST /v1/organizations/external_storage`) registers a bucket in the organization's own cloud account. The endpoint is in beta, so every request must send `efs-2026-10-01` in the `anthropic-beta` header. The `anthropic-version` header is optional here, so Tomás may keep it or drop it.

```bash
curl https://api.anthropic.com/v1/organizations/external_storage \
    -H 'Content-Type: application/json' \
    -H 'anthropic-version: 2026-10-21' \
    -H 'anthropic-beta: efs-2026-10-01' \
    -H "Authorization: Bearer $ANTHROPIC_API_KEY" \
    -d '{
          "provider_config": {
            "type": "aws",
            "account_id": "111122223333",
            "bucket_name": "tripdesk-inference",
            "region": "us-east-1"
          }
        }'
```

Of the two `anthropic-` lines in this curl command, only `anthropic-beta: efs-2026-10-01` is mandatory.